**Cutting batch costs beyond the 50 percent discount**

*Our Claude batch jobs grade test cases, and each request opens with an identical rubric. I'd heard caching only works for live requests. Is anything left to optimize?*

Prompt caching works with the Message Batches API too. It caches prompt prefixes, meaning the leading portion of a prompt, and when the requests in a batch share a prefix, caching can reduce both cost and latency. Your repeated rubric at the start of each request is that kind of shared prefix. Keep one caveat in mind: batch requests are asynchronous and can be processed concurrently and in any order, so cache hits are provided on a best-effort basis. Don't plan your budget on every request in the batch hitting the cache.